Crisis helplines that Claude points to offer several kinds of help. Responders listen without judgment or criticism, help create a plan for staying safe when someone has thoughts of suicide or self-harm, and give in-the-moment guidance on overwhelming feelings and next steps. They can point toward community resources, support groups, or mental health services, and they support people worried about a friend or family member. Helplines provide immediate support, not ongoing therapy, although they can help connect a person with longer-term resources.